# How to request Legacy ZDR for Claude in Microsoft Foundry

Legacy zero data retention (Legacy ZDR) is one of Anthropic's data handling arrangements. For Claude in Microsoft Foundry, it is offered under both hosting options, Hosted on Azure and Hosted on Anthropic. It is available to eligible customers, on request, and Anthropic must approve it.

1. **Identify the Azure subscription.** Legacy ZDR stays off on Foundry until Anthropic enables it for your subscription. ZDR that you hold on a different Azure subscription, or on a Claude Console organization, doesn't carry over.
2. **List the features that your application uses.** Look up each one in Anthropic's feature eligibility table, because Legacy ZDR covers the features marked eligible there. Then check Foundry's feature support list to learn which of those features Foundry offers. Read Anthropic's list of what Legacy ZDR does not cover as well.
3. **Send the request.** Your Anthropic account team and your Microsoft seller can each take it.
4. **Ask separately about Covered Models.** Covered Models are a group of models that require 30-day data retention unless you qualify to use them with zero data retention. Even when the subscription has Legacy ZDR, ask your Anthropic account team whether you qualify.

The contacts differ between the last two steps. A Legacy ZDR request can go through either company, while the question about qualifying for Covered Models goes to the Anthropic account team.